A marketing coordinator at a company on Claude Enterprise opens many new chats in a day. Some are quick summaries and others are longer documents, and each time he wonders which model to choose and what effort level to set alongside it. He would rather not make those two decisions over and over.

Auto addresses this. It is a model router for Claude Enterprise, announced in beta on December 14, 2026, and it picks both the model and the effort level for each new chat in the unified Claude experience. The choice is made chat by chat, so his summary and his document each get their own pick.

It first has to be turned on by an admin, and only admins at eligible Claude Enterprise organizations can do that.